An operations manager has three third-party apps charging Claude usage to his company. He wants most of them held to $100 a month, but the sales tool needs $400.

For apps connected through linked billing (in beta), the Linked platforms page in the Claude Console handles this. He can set a monthly limit, which Console calls a spend cap, for each app, and he can also set a default limit. The default applies to each app separately and isn't a shared cap, so a $100 default gives every app its own $100. For the sales tool, he opens its page under Linked platforms and sets $400, which replaces the default for that app.

The organization's own monthly limit, found under Spend limits, still applies. Requests are refused when either limit is reached, so an app can be stopped while still below its own cap.